**Runbook: checking a Managed Agents session's files from a terminal**

Use this procedure when you need to confirm by hand that a Claude Managed Agents (beta) session in a cloud environment produced its output files, which the agent writes to `/mnt/session/outputs/`.

**Step 1. Copy the session ID exactly.** Take the value that `sessions.create()` returned, which looks like `sesn_011CZx...`. The API validates the prefix, so pass the ID verbatim without trimming or reformatting it.

**Step 2. Run the list command.** With the `ant` CLI:

```
ant beta:files list --scope-id <session_id> --beta managed-agents-2026-04-01
```

The `--scope-id` flag corresponds to `scope_id`, the Files API list parameter that narrows results to one session. Keep the `--beta` flag, because filtering by `scope_id` requires the `managed-agents-2026-04-01` header.

**Step 3. Translate the call for other clients if needed.** On raw HTTP, add the query parameter `?scope_id=<session_id>` and send the header `anthropic-beta: managed-agents-2026-04-01`. In the TypeScript SDK, pass `betas: ["managed-agents-2026-04-01"]` yourself, since `client.beta.files` does not attach that header.

**Step 4. Repeat before drawing conclusions from an empty result.** Output files are indexed roughly 1 to 3 seconds after the session emits `session.status_idle`. A list issued inside that window can come back empty even though the agent wrote its files. Run the command once or twice more.

**Step 5. Read the result with care.** The list also contains the input files that were mounted into the session, so seeing entries does not by itself prove that outputs exist.